Context is the part of a Claude prompt that describes what the reply is for, where it goes, and who reads it. For an app built on Claude Platform, it answers the questions a newcomer would ask about the situation, such as "Is this a text or an email? Who is it from? Does anyone check it before it goes out?" Context is one of three prompt parts, alongside output format and constraints, and it is written as statements of fact.